**Timeline of a computer use approval in Claude Code 2.1.335**

Release 2.1.335 of Claude Code, Anthropic's agentic coding tool, changed how computer use is turned on in macOS and when approvals for it end. An approval now ends after 2 hours without computer use, or after 30 minutes for the clipboard and system shortcuts. It always ends 24 hours after the user approves. The clock times below illustrate these rules for one Mac user.

- **08:55.** The user turns on computer use in `/mcp`. On macOS, Claude Code now asks first, in a dialog that shows its warnings. People who already have computer use on are not asked. In the terminal, typing `/mcp enable` or `/mcp disable` with no server name opens the MCP screen, and typing `all` changes every server.
- **09:00.** The user approves computer use. The 24-hour limit counts from this moment.
- **09:00 to 10:00.** Computer use is active under the newer macOS safety rules that the release adopted. More actions are refused, and more apps have less access.
- **10:00.** Computer use stops for the day.
- **10:30.** Thirty minutes have passed, so approval for the clipboard and system shortcuts ends.
- **12:00.** Two hours have passed without computer use, so the remaining approval ends.
- **09:00 the next day.** Had computer use continued with no such gap, the approval would still have ended here, 24 hours after it was given.